# Code review: fast-mode usage query

The change under review calls `GET /v1/organizations/analytics/usage`, the Claude API's beta token usage endpoint (`read:analytics` scope or Admin API key; organizations with HIPAA readiness enabled get a 400 error). The goal is an oldest-first daily series of fast-mode usage for claude.ai Projects with cost code `CC4410` or with no cost code.

```
GET /v1/organizations/analytics/usage?starting_at=2026-03-01T00:00:00Z&ending_at=2026-03-08T00:00:00Z&order_by=time&limit=2000&group_by[]=speed&tags[claude_project][cost_code][]=CC4410
```

**`order_by=time` does nothing here.** It needs `time_bucket_width`; otherwise it acts like `total_tokens`, which is the default among `output_tokens`, `requests`, `time`, `total_tokens` and `uncached_input_tokens`. Once buckets exist, rows sort by bucket and then by `total_tokens`, highest first.

**Direction is wrong.** `order` defaults to `desc`, which puts the newest bucket first. Set `asc`.

**`limit=2000` is out of range.** The parameter runs from 1 to 1000 and defaults to 20. The fan-out rows by `cost_type` or `token_type` that escape the limit belong to the cost endpoint only.

**Grouping is not filtering.** `group_by[]=speed` breaks out values per inference mode. To keep only one mode, use `speeds[]`, whose values are `fast` and `standard`.

**Usage without a cost code is missing.** Add an empty value for the same key. Values under one key are joined with OR, separate keys are joined with AND, and the empty value matches usage with no value for that key. A request can carry 20 values in total across all keys. A tag filter gets a 400 with a parent organization's API key or where the organization can't use these tags, and its contents can appear in request logs.

```
GET /v1/organizations/analytics/usage?starting_at=2026-03-01T00:00:00Z&ending_at=2026-03-08T00:00:00Z&time_bucket_width=1d&order_by=time&order=asc&limit=1000&speeds[]=fast&tags[claude_project][cost_code][]=CC4410&tags[claude_project][cost_code][]=
```